At a recruiting firm, the script that books interview calls started failing overnight. Some requests return an error body the on-call engineer can't interpret, while a nightly user export seems to stop partway through its list.

Those are two different kinds of problem, and the `build-zoom-rest-api-app` skill in the Zoom plugin for Claude (part of anthropics/knowledge-work-plugins) gives each its own troubleshooting guide. Common Errors, at `troubleshooting/common-errors.md`, covers HTTP status codes, Zoom error codes and error response formats, so it is the place to decode a failed response. Common Issues, at `troubleshooting/common-issues.md`, covers rate limits, token refresh, pagination pitfalls and gotchas.

The engineer would take the unreadable error body to Common Errors. The export that ends early points toward pagination, the fetching of long lists page by page, which Common Issues handles along with token refresh and rate limits.